Spacefast, a plugin in the Claude marketplace, lets users keep improving their published work through chat. Its listing names five things that a user can do this way: change the content or design, share a preview, choose who can open the work, connect their own domain, or restore an earlier version. The work in question can be a website, dashboard, report or small web tool.